**What are the Claude API usage tiers called now?**

Start, Build, and Scale. Anthropic cut the number of Claude API usage tiers to these three on June 26, 2026, leaving fewer tiers to keep track of than before. Usage tiers are the levels that set an organization's rate limits on the API. The consolidation came in the same announcement that raised Claude API rate limits and brought Claude Sonnet and Claude Haiku up to the same limits as Claude Opus at every tier. To see which of Start, Build, or Scale applies to your organization, look in the Claude Console.